Protecting the SDK Secret is the reason a Zoom Video SDK app creates its join credentials on a server. Putting that secret in client code is something the Zoom plugin for Claude lists as a practice to avoid. The credential a user presents when joining a video session is a JSON Web Token signature, and the plugin's authorization reference (`skills/video-sdk/references/authorization.md` in anthropics/knowledge-work-plugins) requires server-side generation for it.